**When is hand-editing the slide XML actually allowed in the pitch-deck skill?**

The PowerPoint XML Reference in the Pitch Agent's pitch-deck skill (GitHub repository anthropics/financial-services) permits direct XML editing in three cases only. The first is modifying properties of existing elements that the python-pptx library doesn't expose. The second is fine-tuning cell formatting after a table has already been created with python-pptx. The third is adjusting specific shape properties that are not available through the python-pptx API.

Each case changes something that is already on the slide. For a table, the order is to build it with python-pptx first and then, if needed, refine the cell formatting in XML.